The refresh icon in Claude's monthly recap sits next to the range dropdown, the control that selects the past month, past 3 months, past 6 months, or past year. Clicking the icon regenerates the recap for the range that is currently selected. Recaps are saved, so a user normally sees the same recap for a given period on all their devices. The monthly recap is a Free, Pro, Max, and Ultra plan feature that appears only when memory is turned on.